# Code review: a `get_prompt` method that drops its arguments

A developer working on a Python MCP (Model Context Protocol) client submitted this method for retrieving a prompt from an MCP server, with a note that the client would insert argument values into the text afterward:

```python
async def get_prompt(self, prompt_name, args: dict[str, str]):
    result = await self.session().get_prompt(prompt_name, {})
    return result
```

**Comment 1: forward `args` to the session.** The method accepts an arguments dictionary and then sends an empty one. In MCP, the parameters of a prompt function on the server are interpolation variables, and the dictionary passed to `get_prompt` is what supplies their values. Take a server with a "format" prompt that expects `doc_id`: the client provides that value as the `doc_id` entry in `args`.

**Comment 2: leave substitution to the server.** The plan to insert values on the client puts the work in the wrong place. The MCP server generates the complete prompt and substitutes the client's values where they belong. In the example server from the Claude Academy course on Claude with Google Cloud's Vertex AI (`mcp_server.py`), the server writes the `doc_id` value between `document_id` tags.

**Comment 3: return the messages.** The caller needs `result.messages`, not the whole result object. Those messages make up a conversation that can go straight to Claude.

The revised method passes the name and the dictionary through and returns the `messages` field:

```python
async def get_prompt(self, prompt_name, args: dict[str, str]):
    result = await self.session().get_prompt(prompt_name, args)
    return result.messages
```